External researchers and journalists are examples of the select third parties who may receive information from an Anthropic research interview, in support of open research and a better informed public. What they may receive is Study Participation Data: the interview responses plus related metadata and account data collected by Anthropic Interviewer on products such as Claude Free, Pro, and Max. Under the terms for sessions finished on September 29, 2026 or later, any choices the participant made in the session are respected where they apply.